Early-access teams, the customers who test a Claude model before its public launch, watch two things, according to Anthropic's February 9, 2026 article: how the model scores on their benchmarks and how it feels in practice. Anthropic said both matter and that they don't always tell the same story. The teams that tested Claude Opus 4.6 took different approaches, but they shared one instinct, which was to throw their hardest problems at the model first.